**I answer slow jobs with `status: "running"`. Should I add those tools to `exclude_tools` to be safe?**

You don't need to do that for those calls. The Claude API's tool result clearing (`clear_tool_uses_20250919`, context editing beta, header `context-management-2025-06-27`) doesn't clear a tool call that you answered with `status: "running"`, and it doesn't clear that call's results either. This holds for every configuration option: no value of `trigger`, `keep`, `clear_at_least`, `exclude_tools` or `clear_tool_inputs` removes such a call. The `exclude_tools` list is broader, since it stops all uses and results of a named tool from being cleared. The reverse also follows: you can't tune these five options to force a call answered as running out of the context.